**Why is there no group ID in my project usage rows?**

*Hi all, I'm fairly new to the analytics side of Claude Enterprise. I want to match project activity to the groups we see in the spend-limits API, but my rows have no group identifier at all. Did I miss a setting?*

You missed a query parameter. On Get Project Usage (`GET /v1/organizations/analytics/projects`), `rbac_group_id` is present only when the request grouped by it, so add `group_by[]=rbac_group_id`. The value is a tagged RBAC group identifier of the form `rbac_group_...`, spelled the same way as in the spend-limits API. Note that a user is attributed to every group they held at any point during each covered UTC day, so grouped rows can sum above organization totals. Your API key needs the `read:analytics` scope.